When a user names no comparable companies, S&P Global's tear-sheet skill has Claude find 3-5 public peers with the competitors tool; when the user does supply comps, every one is shown in a separate column. For the target, each peer and the peer median, the comparison covers EV/Revenue (NTM), EV/EBITDA (NTM), revenue growth % and EBITDA margin % (EV meaning enterprise value, NTM next twelve months). This is the trading multiples table under Valuation Context in the Corporate Development tear sheet from anthropics/financial-services.